Tom left a corporate legal department to open his own employment practice. He remembers memos to the board and instructions to outside firms, and he worries that setting up Anthropic's claude-for-legal litigation-legal plugin will drag him through questions about a life he no longer has.

For solo users, the `/cold-start-interview` skill, which writes the plugin's practice profile, tells Claude to skip the board-memo, reserve-memo and outside-counsel-directive questions entirely. Solo house style covers four things instead: client updates (format, tone and cadence), the retainer or engagement agreement template, privilege conventions (how documents are marked and the review mechanic), and legal hold. The legal hold question stays because, as the skill puts it, "even for a solo, preservation matters when litigation is anticipated." Claude asks Tom for his hold template if he has one.